A new teammate, Hye-jin, inherits a config file with several long identifiers and no comments. She has to fill in a request and is unsure which string belongs in which field.

The request is for Create Federation Rule, the Claude API's beta endpoint `POST /v1/organizations/federation_rules`, which binds an external OIDC identity to a service account. It uses tagged IDs, and in Anthropic's example each kind has its own prefix. An ID beginning `fdis_` is a federation issuer and goes in `issuer_id`. One beginning `svac_` is a service account and goes in `target.service_account_id`. A `wrkspc_` ID is a workspace and goes in `workspace_id`. The `fdrl_` prefix marks the federation rule itself, which comes back as `id` in the response, as in `fdrl_01SDCCSbTxrXDpWc1phhtcfK`.

Sorting by prefix helps her avoid a 400 error, which invalid issuer or service account references produce.